**Is uploading files the only way to get my stuff into Claude Cowork?**

No. Dropping in a few files is one of three options that Austin Lau of Anthropic listed in his June 2026 getting-started article on Claude Cowork, which lives in the Claude desktop app. You can also point Claude at a folder on your computer, or connect an app you use frequently, such as Slack, Gmail, Notion or a CRM. After Claude has material to work with, the next step is to state the outcome: describe the deliverable you want at the end and provide any context Claude needs to produce it.